Building and adjusting Customer Journeys, drafting presets for in-app, SMS, email and push messages, and creating events and audience segments are all tasks in a Pushwoosh project. A user can carry out each of them with natural-language prompts in an AI client by adding the Claude marketplace plugin called Pushwoosh ManyMoney.